Malik gave Claude a tide-table tool for his sailing app, but the reply came back as a request to use the tool rather than an answer, and his script ended there.

Traditional tool calling with the Claude API is a loop that the application drives. It calls `messages.create` with the query and tool definitions. When the stop reason is `tool_use`, it runs the requested tool, adds the output to the messages and calls the model again. The Claude Cookbook baseline (November 24, 2025) does this in Python, with `tool_functions` mapping tool names to functions:

```python
while True:
    response = client.beta.messages.create(
        model="claude-sonnet-4-6", max_tokens=4000, tools=tools,
        messages=messages, betas=["advanced-tool-use-2025-11-20"])
    if response.stop_reason != "tool_use":
        break
    messages.append({"role": "assistant", "content": response.content})
    tool_results = []
    for block in response.content:
        if isinstance(block, (BetaToolUseBlock, ToolUseBlock)):
            result = tool_functions[block.name](**block.input)
            tool_results.append({"type": "tool_result",
                "tool_use_id": block.id, "content": str(result)})
    messages.append({"role": "user", "content": tool_results})
```

A finished answer arrives with the stop reason `end_turn`.